Trial balances, subledger data and journal entries come from an ERP such as NetSuite or SAP. Querying financial data, running variance analysis and pulling historical comparisons call for a data warehouse like Snowflake or BigQuery. Workpapers, reconciliation templates and financial model updates go through spreadsheets, for example Google Sheets or Excel. Dashboards, KPIs and trend data that help explain variances are pulled from a business intelligence platform such as Tableau or Looker. These four connections are suggested in the README for Anthropic's Finance & Accounting plugin.